A Claude Enterprise organization may see its spend shift even though its pricing model has not changed. Billing still follows usage, and for some tasks the agentic kind of work (running code, handling files, returning finished results) consumes more tokens than a short chat exchange. Existing spend controls date from a time when members started in chat or in Claude Cowork, so admins have reason to review them. The change behind this is the move to unified Claude, which puts both in one conversation.